**The Slack plugin's `.mcp.json` for Claude Code**

The `.mcp.json` file is the MCP configuration that the Slack plugin uses in Claude Code. Under `mcpServers` it defines one server named `slack`, with type `http` and the URL `https://mcp.slack.com/mcp`. An `oauth` block supplies the client ID `1601185624273.8899143856786` and the callback port `3118`.

```json
{
  "mcpServers": {
    "slack": {
      "type": "http",
      "url": "https://mcp.slack.com/mcp",
      "oauth": {
        "clientId": "1601185624273.8899143856786",
        "callbackPort": 3118
      }
    }
  }
}
```